**What comes back after relabelling a job**

Hana builds an internal dashboard for a biotech lab that runs agent sessions in a self-hosted environment. After a scientist edits a job's label, she wants to refresh that row on screen, and she had planned to write code that guesses the new row from the values just submitted.

The response already gives her what she needs. Update Work Item, the beta Claude API endpoint `POST /v1/environments/{environment_id}/work/{work_id}`, updates a work item's metadata with merge semantics and returns a `BetaSelfHostedWork` object. That object is the work resource, which represents one unit of work in a self-hosted environment. The example 200 response has `type` set to "work" and includes fields such as `id`, `state` and `metadata`. Hana parses the reply as a `BetaSelfHostedWork` object and redraws the row from it.